**Claude Opus 4.8 now hands my script a long, flat list of review findings. How is my code supposed to know which ones matter most?**

Ask the model to label each one. In a coverage-first prompt, meaning one that tells Claude Opus 4.8 to report every issue including uncertain and low-severity ones, add this sentence:

```text
For each finding, include your confidence level and an estimated severity so a downstream filter can rank them.
```

The model's doubts then arrive as information attached to a finding, not as a reason to drop it. Your downstream filter reads the two labels, confidence and estimated severity, and uses them to order the list, while the finding step keeps its focus on coverage.